A developer reports that Claude Code won't start, and a program assistant says the same about Claude Desktop. Both belong to Mei's organization in Claude for Government, and Mei, the organization owner, is about to ask IT to reinstall the software on both machines.

Before that, she should open **Settings > Readiness** in the organization admin portal and look at the **Enable a product** check. When it is unfinished, no Claude product is enabled for the organization, whether Claude Desktop, Claude Code, Claude for Microsoft 365 or another. With nothing enabled, no client application can start, which would account for both reports at once. The fix is made on the **Config** page by enabling a product there. Mei can do it herself as organization owner, or her tenant administrator can.